**`AADSTS900971` in local Microsoft 365 connector sign-in**

`AADSTS900971` ("no reply address provided") appears when the macOS broker redirect URI is not registered on the local-mode app, the Entra app registration that the local Microsoft 365 connector in Claude Desktop on 3P uses. Register this URI on that app:

```
msauth.com.anthropic.claudefordesktop://auth
```

Once saved, the URI is listed under the **iOS / macOS** section of the registration.